**Linked platforms**, at https://platform.claude.com/keys/linked-platforms, is the Claude Console page on which a customer revisits an app connected through Linked billing (beta on the Claude API). In a typical setup, the customer's Admin approves the app on Claude's approval page and gives it a monthly spend cap, for example $200 USD. Afterward, the customer can use this page to change the cap or to unlink the app.